**Q: I'm a new associate helping with a patent chart. What counts as evidence in the litigation-legal `/claim-chart` skill, and how should the citations point to it?**

A: That depends on what the claims are charted against. For an accused product, the `/claim-chart` skill in Anthropic's litigation-legal plugin lists documentation, manuals, data sheets, source code, teardowns, deposition testimony and expert reports as places to find evidence. For prior art, the pin cite (the exact location in the reference) takes a different form by document type. US patents are cited by column and line, published applications by paragraph, and non-patent literature (NPL) by page or figure. Every cell in the chart is meant to be pin-cited.